No cap on how long a connection lasts, and no cap on its size: these two conditions hold for any HTTP forward proxy placed between Anthropic and an MCP tunnel stack in Claude Enterprise. The stack's setup component and tunnel client can both reach Anthropic through that proxy. If your network's proxy normally enforces a duration or size limit, have the network team lift it for these connections.